**What your Go code owes the Claude API while a programmatic tool call is pending**

Programmatic tool calling lets a custom tool accept the code execution tool as a caller. Setup in the Anthropic Go SDK is short, and one `anthropic.ToolParam` can hold the caller list and sample inputs together:

```go
lookup := &anthropic.ToolParam{
    Name:           "lookup_order",
    Description:    anthropic.String("Look up an order by id. Returns it as JSON."),
    InputSchema:    anthropic.ToolInputSchemaParam{Properties: map[string]any{"order_id": map[string]any{"type": "string"}}, Required: []string{"order_id"}},
    AllowedCallers: []string{"code_execution_20260120"},
    InputExamples:  []map[string]any{{"order_id": "A-1001"}},
}
```

The tool is listed in `Tools` with `CodeExecutionTool20260120Param` beside it. When a call to `lookup_order` is pending, the response contains a `ToolUseBlock`, and the next request has two obligations.

The first is the container id. A container is the environment tied to code execution, and the response reports its id in `response.Container.ID`. The request that answers the pending call passes it back through the `OfString` variant of the container union:

```go
Container: anthropic.MessageCreateParamsContainerUnion{OfString: anthropic.String(id)},
```

A request that leaves the id out is rejected by the API.

The second obligation concerns the user message. It must consist of `tool_result` blocks and nothing else. Consider a shop assistant whose customer types "Also check my refund" while the lookup is running. Bundling that sentence into the same message as the order data breaks the rule, because a text block would sit beside the `tool_result` block. The same holds for any other block type. The application keeps the customer's sentence out of that message and sends only the result.